A token budget worked out on a model older than Claude Opus 4.7 understated usage on Claude Fable 5 and Claude Mythos 5 at their June 9, 2026 launch. Identical text counted as about 30% more tokens, because both new models took over the tokenizer that Claude Opus 4.7 had introduced. Multiplying by a fixed factor gave only an estimate, as the increase varied with the content and the shape of the workload. The accurate route was to send actual prompts to the token counting API with `model: "claude-fable-5"`.